**Bundling an older job's outcome with newer tool answers**

*An async call from earlier in my Messages API conversation just completed. The current response needs an answer too, for a call from Claude's code. One message or two requests?*

One message works. A late result, meaning the later `tool_result` for a call you first answered with `status: "running"`, can sit beside the final result for a programmatic tool call:

```json
{
  "role": "user",
  "content": [
    { "type": "tool_result", "tool_use_id": "toolu_09", "content": "Rows matched: 42" },
    { "type": "tool_result", "tool_use_id": "toolu_02", "content": "Build 5 succeeded" }
  ]
}
```

The same holds when a response has `stop_reason: "tool_use"` and a pending server tool or MCP connector call: late results can join your answers to its `tool_use` blocks. Keep user text out of both messages.